Tempo attributes Claude API usage and cost to Jira work items. It is one of several partner platforms with ready-to-use monitoring integrations, each with its own focus. Honeycomb offers advanced querying and visualization through OpenTelemetry. Grafana Cloud is an agentless integration that comes with out-of-the-box dashboards and alerts. Datadog provides LLM Observability with automatic tracing and monitoring.